**Mantle model IDs**

Model IDs for Mantle, the Amazon Bedrock endpoint that Claude Code can use to reach Claude through the native Anthropic API shape, follow their own format. Each one begins with the prefix `anthropic.` and carries no version suffix. Two examples are `anthropic.claude-sonnet-5` and `anthropic.claude-haiku-4-5`. A correctly formatted ID is not automatically usable, because the Mantle models available to an account depend on what its organization has been granted.